**Q: Our agency uses three email domains. If I verify all three in Claude for Government, do we end up with three admin consoles, one per domain? Could a sister agency's tenant also use one of them?**

The answer to both is no. A Claude for Government tenant can hold several domains, so verifying all three is fine, but the tenant still has a single set of admin portals regardless of how many domains you verify. Which organization a person joins is decided by the routing rules that tenant administrators write on the Identity and access page. As for sharing, a verified domain can belong to only one tenant, so a domain verified on yours cannot also be verified on another agency's tenant.